"Defaults are starting points; the user's judgment is the actual content." This line sets out who determines the framework recorded in the practice profile, the configuration file produced when Anthropic's litigation-legal plugin is set up. Defaults are offered during the interview, but deciding the framework on the user's behalf is listed as outside the job of the `cold-start-interview` skill, which runs that interview and is published in the claude-for-legal GitHub repository.